**Q: Can I switch the layout or flip my own camera preview from code in the Zoom UI Toolkit?**

Yes, the Zoom Video SDK UI Toolkit has control methods for both. `changeViewType()` switches the view mode, and `mirrorVideo()` mirrors the self video, meaning the user's own video. A third control method, `isSupportCustomLayout()`, checks device support. The ui-toolkit skill of the partner-built Zoom plugin in Anthropic's knowledge-work-plugins repository groups these three together as the toolkit's control methods. If your app also needs to know when the view mode has changed, the toolkit's `onViewTypeChange()` event listener reports that.